Priya runs IT for a mid-sized architecture firm whose Claude account is on the Enterprise plan. A friend at a smaller studio told her that their Claude account had gained a single screen for handling everything added to Claude, and Priya wanted to know why her firm had nothing like it yet.

The difference came down to plan type. The screen her friend described is the Plugins page, one place to find, add, and manage skills, connectors, and plugins. According to a claude.com changelog entry, the Plugins page started rolling out to Team plans first, and Enterprise plans were to follow in the coming weeks. Her friend's studio was on a Team plan, so it fell in the first group. Priya's Enterprise organization belonged to the second group, which the changelog placed after Team plans.